**Q: I'm pretty new to this and I'm terrible at explaining which bit of a page I mean. Can I just point at something in the Claude Code desktop preview instead?**

Yes. Claude Code on desktop can show your running app in a preview within the desktop interface, and in that preview you can select visual elements and pass your feedback on them directly to Claude. Claude then uses that feedback to iterate. If one element of your app's UI looks wrong, you select it in the preview and tell Claude what should change. Anthropic introduced this as part of the Claude Code desktop updates announced on February 20, 2026.